Month end is approaching, and a controller relies on the summaries and stored lookups that his team has already built in NetSuite. Before connecting Claude, he wants to see whether those are covered. The NetSuite listing in the Claude marketplace names two matching pairs among its tools. For reports, the tools are `ns_listAllReports` and `ns_runReport`. For saved searches, they are `ns_listSavedSearches` and `ns_runSavedSearch`. Each pair has the same pattern in its names: one tool begins with "list" and the other with "run". The spelling differs slightly, because only the report listing tool contains "All". He can confirm all four names at claude.com/marketplace/plugins/oracle-netsuite, where the listing says that it connects Claude to NetSuite data for analysis and insights.